**Refactoring recipe: flatten the links, then index the long files**

Use this recipe on an Agent Skill whose supporting files have piled up behind `SKILL.md`, the file Claude reads when the Skill becomes relevant.

**1. Find chains.** Look for a reference file that is reachable only through another reference file. A typical chain runs from `SKILL.md` to `advanced.md` and then to `details.md`, where the actual information lives. That is too deep. Claude might partially read a file it finds through nested references, previewing it with something like `head -100`, and the information it gathers is then incomplete.

**2. Link everything from the top.** Keep references one level deep, so that Claude reads complete files when it needs them. Basic usage stays in `SKILL.md`:

```markdown
# SKILL.md

**Basic usage**: [instructions in SKILL.md]
**Advanced features**: See [advanced.md](advanced.md)
**API reference**: See [reference.md](reference.md)
**Examples**: See [examples.md](examples.md)
```

**3. Count lines.** A reference file that runs past 100 lines should start with a table of contents. A partial preview then still reveals all that the file offers, and Claude can choose between a full read and a jump to one section.

**4. Write the contents list.** Anthropic's example puts it right under the title, with `##` sections of matching names below:

```markdown
# API Reference

## Contents
- Authentication and setup
- Core methods (create, read, update, delete)
- Advanced features (batch operations, webhooks)
- Error handling patterns
- Code examples

## Authentication and setup
...

## Core methods
...
```